**Asking Claude Tag to re-run failed CI jobs**

Retrying failed jobs, re-running a whole workflow run, cancelling one mid-run, or starting a `workflow_dispatch` workflow are all requests Claude can handle from a Claude Tag channel. So are turning a workflow on or off and deleting runs, logs, or artifacts. Claude can also inspect runs, jobs, logs, and artifacts to track a pull request's CI and report back. This full list holds for a GitHub repository granted **Read and write**. A repository marked **Read-only** limits Claude to viewing workflow runs without modifying them.